Learn with Coursera is a plugin listed in the Claude plugin marketplace on claude.com. It acts as an AI learning advisor and turns a learning goal into a personalized Coursera experience. The plugin has one stated dependency: the Coursera connector must be enabled, because catalog search and content delivery both depend on it. The connector supplies the catalog tools that the plugin uses to find and hand over Coursera material.